The version drift strategy in the Zoom plugin's phone skill is a set of four practices for Zoom Phone integrations. Inbound payloads are normalized in one adapter layer. Endpoint constants are centralized by version target. Optional payload fields go behind feature flags. Event handlers for both webhooks and Smart Embed (the Zoom Phone iframe) stay tolerant of added fields and enum expansion. The Zoom plugin is partner-built and is published in Anthropic's knowledge-work-plugins GitHub repository.